**When is it safe to clear leftover Claude Desktop copies from an SSH host?**

*Our pilot device has `sshHostProgramsPreinstalled` on, and its SSH remote sessions work with the preinstalled remote server and Claude Code. The rest of the fleet gets the key next week. Can we start clearing `~/.claude/remote/srv/` and `~/.claude/remote/ccd-cli/` today?*

Hold off. A working pilot isn't enough, because cleanup on a host has two prerequisites. First, every device that connects to that host must have the key on; without it, Claude Desktop puts both programs in home directories. Second, no work may still be running from those copies. Once both hold, ask each SSH user to delete their own copies from the two folders. An administrator shouldn't delete them as root.